**The Anthropic Ruby SDK seems to offer two ways to recover from a refusal: a `fallbacks` parameter and some middleware class. How do I pick? Is one the newer replacement?**

Your provider decides it. Both are beta mechanisms for continuing after a refused request, for example on Claude Fable 5.2, and they differ in who does the retry.

When the provider supports server-side fallbacks, the request carries the parameter: `fallbacks: [{model: "claude-opus-4-8"}]` on the beta messages call, with the beta header `server-side-fallback-2026-07-01`.

When the provider has no server-side support, leave `fallbacks` out of the request. The SDK performs the retry itself through `Anthropic::BetaRefusalFallbackMiddleware`, which you supply when creating the client, together with one `Anthropic::BetaFallbackState` per conversation. With neither mechanism configured, a refused request simply stops, because fallbacks are opt-in.